**Q: I'm new to the Claude Security plugin. My scan stopped, I left it for a long while, then I ran `/claude-security continue the scan`. The duration at the end looks huge. Does it count the time the scan was just sitting there?**

It does. For a continued scan, the reported duration includes any time the scan sat stopped. The continue-scan recipe in the Claude Security plugin for Claude Code requires Claude to say so in every delivery message made under that recipe. The delivery message itself comes from the original scan's recipe, either `scan-codebase.md` or `scan-changes.md`, and the continue-scan recipe adds this statement about the duration to it.